Among the Admin API fields for a customer-linked Enterprise Frontier Safeguards (EFS) workspace on Claude Platform, `external_key_id` is the one that depends on an earlier, optional step. It carries the customer's encryption key when the platform company has registered one and has nothing to hold otherwise. Set it with care: the attachment is permanent, and Anthropic's record of the key can't be deleted, even once the workspace is archived and the user profile is gone.